**Q: My Claude Tag update code sends null for every setting I don't want to touch. Null just means "leave it alone," doesn't it?**

It does not, and that code would clear those settings. In the beta Claude Tag API, `BetaClaudeTagSettingsUpdate` holds the settings to change, and a setting sent as null is cleared, so it is inherited. The way to keep a setting as it stands is to leave it out of the update, because a setting left out is unchanged. Reserve null for the case where a stored value should be removed and the setting inherited, and omit everything that should stay the same.